**Worked example: a month of bookings with Numbers Game – Square**

Suppose an accountant has a client with two Square locations and uses Numbers Game – Square, the Claude marketplace plugin that books Square point-of-sale activity into a client's QuickBooks Online or Xero books. The month's work falls into three requests.

*Sales.* The accountant asks Claude to book the month's sales. Because the plugin writes a summary journal per location, this client gets two. Each journal takes in card and cash takings, gift cards, tips, sales tax, refunds and discounts, and sends every category to the income account the firm picked. According to the plugin's listing, the journal is displayed first, and Claude posts only the journal that the accountant saw. The period summary tools are `square_propose_period_summary`, `square_book_period_summary` and `square_reverse_period_summary`.

*Payouts and fees.* Next the accountant asks for payouts to be booked. The plugin matches each Square payout to the bank and records the processing fees for that payout. The payout tools are `square_list_payouts`, `square_get_payout_breakdown` and `square_book_payout`.

*Tie-out.* The last request is a tie-out, which compares Square's totals with what was booked. It also shows what was held back and the reason, so the accountant can see which items were not booked and why. The tool named for this step is `square_tie_out`.